**Q: My tool is defined somewhere in the conversation, so `tool_reference_unresolved` from the Claude Messages API must be a false alarm, surely?**

Being defined somewhere isn't enough, because position matters. In the Claude Messages API, `tool_reference_unresolved` is an HTTP 400 error meaning that a tool change or an MCP tool listing refers to a tool or MCP server that is not defined at that position in the conversation. Find the tool change or listing that makes the reference, then check whether the tool or server it names is defined at that exact point. The reference can be to an MCP server as well as to an individual tool. The error's `details` object has the type `ToolReferenceUnresolvedErrorDetails`.